**Q: I've used a few market data APIs, and I heard that the Coinbase connector for Claude goes beyond account info and has a whole group of tools for products and prices. Six, I think?**

A: That's right. The Coinbase connector for Claude has six product and market data tools, and every name starts with `coinbase_products_`:

- `coinbase_products_list`
- `coinbase_products_get`
- `coinbase_products_ticker`
- `coinbase_products_candles`
- `coinbase_products_book`
- `coinbase_products_best_bid_ask`

The connector's listing in the Claude marketplace says that you can look up products and market prices alongside viewing your Coinbase account. These six make up the largest group among the connector's 14 tools. Access is read-only throughout, and previewing or placing trades happens in the Coinbase app.